Ravi supports a university research-computing group where people reach Claude Code through the terminal, VS Code, and scripts. He set one required sign-in method and wants to know whether every entry point respects it.

On Claude Code v2.1.212 or later, `forceLoginMethod` applies to all of these login paths: the terminal, the VS Code extension, the Agent SDK, `claude setup-token`, `/install-github-app`, and gateway sign-in.

The terminal's interactive login screen needs a caution. On that screen, reached through `/login` or first-run onboarding, a value of `claudeai` or `console` makes Claude Code pre-select that method. Ravi shouldn't rely on either value to block other logins there. If his aim is to tie claude.ai logins to the university's organization, he also sets `forceLoginOrgUUID`, which terminal, VS Code extension, and Agent SDK logins verify for claude.ai accounts.